Running a neuroscience group means that Professor Adeyemi fields the same questions every month: which model suits this experiment, and what settings should it use? One student has samples processed in many batches, another runs multiome assays, a third does scATAC-seq, and a rotation student has just started on spatial transcriptomics.

The scVI-Tools skill bundle for Claude matches this mix. It is particularly useful for researchers working with multi-batch experiments, multimodal assays (CITE-seq, multiome), spatial transcriptomics or scATAC-seq who need guidance on model selection, parameter tuning and best practices. The bundle is a single skill covering deep learning-based single-cell analysis with scvi-tools. Each student can download the scvi-tools skill ZIP file, install it in Claude Code or Claude.ai, describe the experiment, and ask Claude which covered model fits and how to tune it.